A developer inherits a Claude connector for a publishing tool. Its upload code returns `resultType` `upload_required`, while newer examples show something else, and she wonders whether uploads will break.

Both shapes are upload requests, the reply that tells Claude where to send a file, from the experimental MCP extension `io.modelcontextprotocol/files`. Before the extension adopted `input_required`, an upload request had the `resultType` `upload_required`, with `uploads` directly in the result. The current form puts `uploads` in `_meta`:

```json
{
  "result": {
    "resultType": "input_required",
    "requestState": "...",
    "_meta": {
      "io.modelcontextprotocol/files": {
        "uploads": [
          {
            "fileId": "file-1",
            "url": "https://upload.example.com/u/01JD3V7K2M?sig=...",
            "headers": { "Content-Type": "application/pdf" },
            "credentials": "omit"
          }
        ]
      }
    }
  }
}
```

Claude accepts both forms, so the result type in her inherited code isn't refused. The extension is still experimental, and breaking changes are expected.